`last_error` and `last_error_at` record the message and the time of the most recent failed delivery to an Anthropic telemetry destination, and they always change together. A later successful delivery doesn't clear them. If `last_success_at`, the time of the most recent successful delivery, is later than `last_error_at`, a delivery has succeeded since that failure. All three fields come from the `anthropic_telemetry_destinations` data source in the Anthropic Terraform provider.